**Q: `"error"` or `"drop_block"` for `prefix_mismatch_behavior` in production on Claude Fable 5.2?**

Keep `"error"` if a mismatch can only mean a bug in your code. It's the default for `thinking.block_binding.prefix_mismatch_behavior`, which decides what happens when a request fails the prefix check, meaning it sends thinking blocks back after `system`, `tools` or earlier messages changed. With `"error"`, the request gets a 400.

With `"drop_block"`, the affected blocks are dropped and the conversation continues without that reasoning. Use it to keep traffic flowing while you fix the edit that causes the mismatch, then switch it off. It isn't meant as a long-term setting, because dropping blocks can raise output tokens. Setting it requires the `thinking-binding-controls-2026-08-01` value in the `anthropic-beta` header.